`x-amz-security-token` is the header that carries `$AWS_SESSION_TOKEN` in a signed cURL request to Amazon Bedrock's `bedrock-mantle` endpoint. It works with two other signing parts: `-u` supplies the access key ID and secret key, and `--aws-sigv4` names the region and service. The remaining headers are `content-type: application/json` and `anthropic-version: 2026-10-21`. This example targets `us-east-1`:

```bash
curl https://bedrock-mantle.us-east-1.api.aws/anthropic/v1/messages \
  --aws-sigv4 "aws:amz:us-east-1:bedrock-mantle" \
  -u "$AWS_ACCESS_KEY_ID:$AWS_SECRET_ACCESS_KEY" \
  -H "x-amz-security-token: $AWS_SESSION_TOKEN" \
  -H "content-type: application/json" \
  -H "anthropic-version: 2026-10-21" \
  -d '{
    "model": "anthropic.claude-opus-5-5",
    "max_tokens": 1024,
    "messages": [
      {"role": "user", "content": "Hello, Claude"}
    ]
  }'
```